Copying commands verbatim is about to cause trouble for a developer at a film post-production studio. The install behind their render-queue assistant was named `edit-bay`, and the credential-swap commands in front of them mention a different name.

The steps for replacing the connect token of a Claude Enterprise MCP tunnel assume defaults unless a step says otherwise: Helm commands use `values.yaml` and the name `mcp-tunnel`. An install with another install name uses that name in place of `mcp-tunnel` in each of its steps and commands, and this extends to commands on linked pages. For the studio, the check of which Secret each pod reads becomes:

```bash
kubectl -n edit-bay get pods -l app.kubernetes.io/instance=edit-bay,app.kubernetes.io/component=gateway \
  -o jsonpath='{..env[?(@.name=="TUNNEL_TOKEN")].valueFrom.secretKeyRef.name}'
```

Both the namespace and the instance label change.